**Why an MCP client repeats `tools/call` with a new id**

In Model Context Protocol (MCP) version `2026-07-28`, a client may send `tools/call` with id 1 and then send `tools/call` a second time with id 2. Between the two, the server answered with an `InputRequiredResult` asking for the client's filesystem locations. The second call supplies those locations in `inputResponses` and includes the `requestState` alongside them. When the server's input request was `roots/list`, this sequence is the message flow of Roots, a feature deprecated as of that version.